Oscar heads a data team, and one of his analysts had a cap raised automatically during a busy week. The analyst asks what the cap will be once the increase is undone.

The answer sits in `items.auto_raise.reverts_to` of `anthropic_effective_spend_limits`, a data source in the public-beta Anthropic Terraform provider. This attribute describes what the revert does, and it has two variants.

With the `amount` variant, the revert restores the per-user limit the member had before the raise. That figure is in `reverts_to.amount.amount`, a non-negative integer decimal string in the minor unit of the limit's `currency`. With the `inherited` variant, the revert removes this limit, so that an inherited limit applies to the member again. Oscar checks which variant is present and tells the analyst accordingly.